**Timeline: from a `/hookify` request to an active rule**

The hookify plugin in Anthropic's claude-plugins-official repository creates hook rules as markdown files. This sequence follows the example workflow in its `/hookify` command file.

**1. The request.** A user types "/hookify Don't use rm -rf without asking me first".

**2. The question.** The command file has Claude ask whether to block the command or just warn. The user picks "Just warn".

**3. The location.** The rule must be written to the `.claude/` directory of the project, meaning the current working directory. The plugin's `.claude/` directory is the wrong place.

**4. The file.** Claude's next step is to create `.claude/hookify.dangerous-rm.local.md`. Its frontmatter has four fields and omits `action`, because warning is the default:

```markdown
---
name: warn-dangerous-rm
enabled: true
event: bash
pattern: rm\s+-rf
---
```

A warning message headed "Dangerous rm command detected" follows the frontmatter.

**5. Recovery, if the write fails.** The command file lists four checks: print the current working directory with `pwd`, ensure that `.claude/` exists and use `mkdir` if it does not, fall back to the absolute path `{cwd}/.claude/hookify.{name}.local.md` if needed, and verify the result with Glob or `ls`.

**6. The next tool use.** The rule is now in force. Hookify rules need no restart, whether they are new or have just been edited.

**7. The test.** The command file recommends trying a rule immediately after creating it, which here means triggering the `rm -rf` warning.